**Q: What does the legal-clinic plugin have a student cover with an immigration client, and is there anything to tread lightly on?**

When a clinic provides no template of its own, the default immigration list in the `/legal-clinic:client-intake` skill (Anthropic's claude-for-legal repository) covers six topics:

- current status and how the client entered
- prior applications, removals and encounters with ICE/CBP, the immigration and border agencies
- country conditions relevant to any asylum or withholding claim
- family members and their statuses
- criminal history
- timeline urgency: pending hearings, deadlines or NTAs (notices to appear)

Criminal history is the item marked sensitive. The skill's instruction is to explain to the client why the question is being asked.